**Q: I'm a broker, and our leads are often shared across agents. Can Claude's BoldTrail plugin reach those shared leads and our campaigns, or only an individual's contacts?**

It reaches both shared leads and campaigns. The BoldTrail plugin for Claude can work with ponds, which are BoldTrail's shared lead pools, and with offices and office members. On the campaign side, it can find Smart Campaigns and assign one to a contact. The scope still depends on who is signed in: the plugin only recognizes the contacts, offices and records associated with your BoldTrail account and role, and assigning a campaign, like any other action, is performed as you.